Filling in the renewal request for a florist-ordering assistant, a developer has the shop's refresh token ready but can't tell how the app proves its own identity.

A refresh in Linked billing (the Claude Platform OAuth beta feature for billing a customer's Claude usage to that customer) carries the app's client authentication alongside the refresh token. That means two values: the app's `client_id` and a client assertion. The assertion is a JWT that the app's identity provider issues for the app's **Expected audience**, set up as the app's client authentication.

Anthropic's refresh samples take it from the `CLIENT_ASSERTION` shell variable or from the file whose path is in the `CLIENT_ASSERTION_FILE` environment variable. In Python:

```python
import os
from pathlib import Path

assertion_file = Path(os.environ["CLIENT_ASSERTION_FILE"])
client_assertion = assertion_file.read_text().strip()
```

The value goes into the request's `client_assertion` field, with `client_assertion_type` set to `urn:ietf:params:oauth:client-assertion-type:jwt-bearer`.